A chat in which Claude ignores your bank data may be one that began from an artifact or has already run code or created files, and such chats have no access to it. A new chat outside a project avoids that. Also update the iOS or Android app, tell Claude to use your linked accounts, and confirm that the Plaid bank connector is switched on. As a last resort for the app, start a new chat at claude.ai in a browser, signed in to the same account. The accounts involved come from Personal Finance, a US beta on Pro, Max and Ultra plans.